`ClaudeRunnerPollStale` is a sample Prometheus alert for the runner in Claude Code self-hosted environments, which are in public beta on Team and Enterprise plans. The runner is the process that executes cloud sessions on your hosts. This warning-severity rule fires once a runner's last poll is more than 60 seconds old and the condition has lasted 2 minutes. The threshold is a starting value to tune for your fleet.

```yaml
- alert: ClaudeRunnerPollStale
  expr: claude_code_self_hosted_runner_last_poll_age_seconds > 60
  for: 2m
  labels: {severity: warning}
  annotations:
    summary: "Runner {{ $labels.pod }} has not polled in >60s"
```